Before a new model capability or an experimental feature joins the standard Claude API, there is a way to reach it ahead of time. Running agent sessions on your own hosts with prebuilt workers, part of the Claude Managed Agents beta, is an example, and it requires `managed-agents-2026-04-01`. Values like that one, which unlock what is not yet standard, are called beta headers.